**File-pointer substitution in MCP app hosts**

File-pointer substitution is what a host such as claude.ai or Claude Desktop does with an MCP tool result that exceeds its size cap, according to the payload-budgeting reference of Anthropic's `build-mcp-app` skill (mcp-server-dev plugin). The host puts a file-pointer string where the server's JSON would have been. The MCP app widget, an interactive UI rendered inline in chat, then gets non-JSON in `ontoolresult`, and `JSON.parse` throws. What reaches the user is something like "Bad payload: SyntaxError: Unexpected token 'E'", which gives no hint that size was the cause.